`file_path` is an identifier type in Claude for Office `access_policies` that matches the open document by its location. Combined with the `startsWith` operator and a path prefix, it lets a `deny` on `addin.access` block the add-in on documents in a given place. This suits files that can't carry a sensitivity label, such as those on a network share.

```json
{
  "effect": "deny",
  "action": "addin.access",
  "resource": {
    "type": "open_file",
    "identifiers": [{ "type": "file_path", "startsWith": "//fileserver/restricted/" }],
    "description": "Restricted share"
  }
}
```